**Q: Hi! I'm new to Anthropic's Go library and my lead asked me to script changes to the list of IP addresses our organization allows. Is there a call for that, and is the update a PUT?**

There is a call, and the update is a POST rather than a PUT. The Anthropic Go SDK exposes the organization's IP allowlist as a beta resource, `client.Beta.Organization.IPAllowlist`, with two methods. `Get` sends GET /v1/organizations/ip_allowlist to read the allowlist, and `Update` sends POST to that same path to change it.

```go
// query: anthropic.BetaOrganizationIPAllowlistGetParams
list, err := client.Beta.Organization.IPAllowlist.Get(ctx, query)

// params: anthropic.BetaOrganizationIPAllowlistUpdateParams
list, err = client.Beta.Organization.IPAllowlist.Update(ctx, params)
```

Each method returns `*anthropic.BetaIPAllowlist` and an error, which is why the example reuses one variable for both results.